**What's `Anthropic::MessageCreateParams` for, and how do I pass it to `messages.create`?**

It's the full params class for that method in the Anthropic Ruby SDK. One instance holds the arguments of the request, such as `max_tokens`, `messages` and `model`. You then expand it into the call with Ruby's double splat, `**`:

```ruby
anthropic = Anthropic::Client.new

params = Anthropic::MessageCreateParams.new(
  max_tokens: 1024,
  messages: [Anthropic::MessageParam.new(role: "user", content: "Hello, Claude")],
  model: Anthropic::Model::CLAUDE_OPUS_5_6
)

anthropic.messages.create(**params)
```

The result is equivalent to writing those same keyword arguments directly in `anthropic.messages.create(...)`. Note the two classes involved: `Anthropic::MessageCreateParams` describes the whole request, while `Anthropic::MessageParam` describes a single message within it.